A plugin author testing failure cases wants to know what happens to tool visibility when company policy can't be read, and how a running loop comes to decide again about a tool it has already judged.

At the `tool.offer` event, Claude Code's sec-default mod errs toward the organization. If there is no policy to read, or if its hook fails before it passes the tool on, every tool continues past the `user` tier, the tier where a person's installed plugins sit. Those plugins then get no say on any tool at that event.

The mod reads the policy through the memo, and a loop holds each answer it received. The answer stays held until a mod has the loop ask again:

```ts
$.ui.invalidate("tool.offer")
```

That second ask runs the sec-default hook just as the first ask did.